**No `create` or `delete` for a rule's workspaces, an account's workspaces or workspace members**

Rust code that attaches a workspace to a federation rule, gives a service account a workspace, or puts a member into a workspace will not find a `create` method for the job. Reversing any of those steps has no `delete` method either. In the Anthropic Rust SDK, these three sub-resources under `client.organization()` name the `POST` request `add` and the `DELETE` request `remove`.

```rust
client.organization().service_accounts().workspaces().add(add_params).await  // WorkspaceAddParams
client.organization().workspaces().members().remove(remove_params).await     // MemberRemoveParams
```